File checks, in beta within Inference hooks for Claude Enterprise, hold on to neither the file nor its file frame once the verdict is in. The file frame is the data about an upload that goes to the organization's AI security server for an allow or deny decision. The records that a file check keeps for itself contain no file name, label or content. If the check refuses an upload, that upload isn't stored.